"Burden rate is set" is the kind of confirmation a plant gets when it keeps its rates in the environment rather than on its rates page: the statement says the value can be read and leaves the number out. The profile likewise notes only the state, "set in environment". This is how the `onboarding` skill of Claude for Manufacturing handles the plugin's stricter option, in which the plant defines `MFG_*` variables such as `MFG_BURDEN_RATE` in the environment where its Claude session runs.